The Anthropic and Material survey behind the 2026 State of AI Agents Report found that nine in 10 leaders reported AI agents were shifting how their teams work. By their account, employees were spending more time on strategic activities, relationship building and skill development rather than routine execution. Anthropic published the finding in an article on December 9, 2025.